An engineer at an architecture firm writes channel-specific guidance for Claude in Slack and copies the whole workspace guidance into it, afraid that the channel's text will replace the broader text.

The copy is unnecessary. In the Claude Tag API (beta, Claude Enterprise organizations only), `instructions` accumulates across the levels where settings are stored: the organization's Slack defaults, the workspace and the channel. The texts are joined broadest first, with a blank line between them. The nearest level doesn't override the others.

If the Slack defaults, workspace and channel each hold one sentence, the value that applies looks like this:

```
Use metric units.

Refer to projects by their code names.

This channel covers the library renovation.
```

The engineer should store only the last line on the channel. When no level has any text, `instructions` is `null`.